**Q: Our iOS Zoom Meeting SDK work is going fine, and now the team wants an Android version too. Does the Zoom plugin have a matching page for Android, and will I need separate Android docs for authentication and signatures?**

There is a matching page. In the meeting-sdk skill references of the partner-built Zoom plugin, part of Anthropic's knowledge-work-plugins repository, `android.md` gives the Android equivalents of the iOS pointers in `ios.md`. For auth and signature concepts, the iOS pointers page sends you to two other files, `authorization.md` and `signature-playbook.md`, and describes their concepts as shared across platforms. Read `android.md` for the Android-specific starting points, and use those two shared files for authorization and signatures on both iOS and Android.